**What the `eks.amazonaws.com/role-arn` annotation triggers**

`eks.amazonaws.com/role-arn` is a Kubernetes ServiceAccount annotation that the EKS pod identity webhook detects. The webhook then automatically projects an IRSA (IAM roles for service accounts) token with `aud: sts.amazonaws.com` and exposes its path as `AWS_WEB_IDENTITY_TOKEN_FILE`. That token serves AWS role assumption and AWS API calls. It is not meant for the Claude API Workload Identity Federation exchange, which needs a second token with `audience: https://api.anthropic.com` mounted at a dedicated path.

```yaml
apiVersion: v1
kind: ServiceAccount
metadata:
  name: inference-worker
  namespace: inference
  annotations:
    eks.amazonaws.com/role-arn: arn:aws:iam::123456789012:role/inference-worker
```